When reasoning is missing from a Claude Messages API response, or an error comes back, look at what else the request contains. Two request features do not combine with thinking, the stage in which Claude works through a problem before answering. One dictates that Claude must call a tool, and the other writes the opening of Claude's reply in advance. These are the forced tool call and the prefill, and either one skips thinking or triggers an error.